Build run-to-run variance is the score difference between artifacts generated from the same prompt. It matters in evals for Claude-powered apps where the prompt being tuned stochastically builds a memory store, a retrieval index or a synthesized corpus, and the eval scores reads against the result. If each variant is built once and all reps (repeated eval runs) read that build, this variance is sampled a single time per variant. No gate sees it, extra reps cannot reveal it, and it can exceed the scoring noise that the reps' confidence intervals do measure.